**Q: So frustrating: my Claude agent clicks right next to the toggle I want, but not quite on it. It obviously knows where to go. How do I fix these near misses?**

Near misses have three likely causes, according to Anthropic's guide "Best practices for computer and browser use with Claude" (May 13, 2026, covering the Claude 4.6 family and Opus 4.7). The target may be very small, like a checkbox, icon or toggle. A very high-resolution source (4K+) may have lost detail during downscaling. Or the image may be distorted because it was forced into a non-native aspect ratio.

For dense UIs, the guide suggests setting `enable_zoom: True` in the computer tool's configuration, which lets the model inspect a region at higher resolution before clicking. It also suggests capturing at a lower DPI or cropping to the relevant screen region before downscaling, and preserving the source aspect ratio when you resize.